During marathon debugging sessions, a game developer notices that Claude Code summarizes the conversation on its own at a point he didn't choose. He wants to decide how much history builds up before that happens.

The setting he needs is the auto-compact window: how full the context window gets before Claude Code compacts automatically. The command `/autocompact [auto|<tokens>]` sets it and requires Claude Code v2.1.221 or later. It has three forms.

A size sets the window:

```
/autocompact 500k
```

The word `auto` returns to the window tuned for his model:

```
/autocompact auto
```

With no argument, `/autocompact` opens a dialog that shows the current window.

Claude Code saves the value to user settings and also applies it to the current session, so the debugging session he is in picks up the change. Other configuration can override the saved value.